**The `user` field of project document metadata**

`user` describes the creator of a project document in the response of Get project document metadata, the Claude API compliance endpoint `GET /v1/compliance/apps/projects/documents/{document_id}/metadata`. When present, it is an object with `id`, the tagged user ID, and `email_address`. The field is null in two cases: the creator's account has been deleted, or the creator is no longer a member of an organization that the key may read.

```json
"user": {
  "id": "user_01WxYzAbCdEfGhJkMnPqRsTu",
  "email_address": "jane.doe@example.com"
}
```